**Q: Which plugins accepted a Claude account at launch? I think HubSpot was one.**

HubSpot wasn't live yet. When Anthropic launched the Sign in with Claude beta on December 16, 2026, HubSpot and Plaud were announced as coming soon. The plugins that users could sign in to with their Claude account at launch came from Airtable, Apollo, Clerk, Consensus, Descript, Evernote, Harvest, HyperFrames, Lucid, monday.com, Netlify, Runway, Sentry, Supabase, Supermetrics, Vercel, vidIQ, Webflow, Wix, WordPress.com, Zapier and Zoho. Sign in with Claude lets a user sign up for or log in to a supported plugin with a Claude account, and those 22 names made up the launch list.